**I ran `go install` for Anthropic's `ant` CLI and it finished, yet my shell says the command doesn't exist. What did I miss?**

Check your `PATH` first. When you build `ant`, the Claude Platform command-line tool, from source, `go install` puts the binary in `$(go env GOPATH)/bin`. Your shell finds it only if that directory is on `PATH`, so add it when it's missing:

```bash
export PATH="$PATH:$(go env GOPATH)/bin"
```

Confirm as well that you used the full module path, including the `v2` segment:

```bash
go install github.com/anthropics/anthropic-cli/v2/cmd/ant@latest
```

Installing this way also has a toolchain requirement, which matters if you repeat the setup on another machine: Go must be version 1.26.11 or later.